**Who manages it, which one, which release**

Three questions are answered whenever a Claude Messages API request references an Agent Skill: who manages the Skill, which Skill it is, and which published version to run. For a slide deck, the answers can be Anthropic, the PowerPoint Skill, and the most recently published version. Each answer has its own field in an entry of the `container.skills` array. Management goes in `type`, the identifier goes in `skill_id`, and the release goes in `version`, as in this Python argument:

```python
container={
    "skills": [{"type": "anthropic", "skill_id": "pptx", "version": "latest"}]
}
```